Halving the price of Claude Opus 5.6 ($4 input, $20 output per million tokens, Moderate latency) without losing its 1M-token context or 128K max output leads to Claude Sonnet 5.6, at $2 / $10 and rated Fast. Doubling it leads to Claude Fable 5.2, at $8 / $40 and also Moderate. Claude Haiku 5.5 starts from $0.10 / $0.50 and is rated Fastest. All four have identical context and output limits. Thinking effort and the lengths of prompt and output affect the latency that is actually observed.